A museum's audio-guide assistant follows visitors from room to room. When someone enters the Egyptian gallery, the app slips a fake user turn into the chat: "(Note to assistant: we are now in room 12.)"

Mid-conversation system messages are the Claude API feature for this. They let a developer append a system message partway through a conversation, so the room change no longer has to pose as something the visitor said. This works on the models that accept it, so the guide's model needs checking first.

There are also turn-scoped system messages, which have their own beta header and are worth reading about for a short-lived note such as "this gallery closes in five minutes." If the app caches its exhibit descriptions, the effect on the prompt cache matters too. How to append the message, the accepting models, the header and the cache effect are at `https://platform.claude.com/docs/en/build-with-claude/mid-conversation-system-messages.md`.